**Q: It's 25 tokens in a huge prompt. Even at the top of the system prompt, wouldn't most of my cache still hit?**

None of it hit when Anthropic measured this. On August 18, 2026, a 20-issue triage job on Claude Sonnet 5 with the 5-minute prompt cache carried a 25-token status line at the front of the system prompt. The runs read nothing from the cache.

The average run cost $4.24 USD across three runs ($4.12 to $4.47 USD), and a later re-run gave $4.28 USD. That is more than the same job cost with caching turned off. Moving the line to the end of the newest user turn, after the last cache breakpoint, brought the average to $0.59 USD.